frontend-design is an official Claude Code plugin for UI development. It produces production-grade UI and avoids generic aesthetics. It is the single entry in the Frontend category of the claude-automation-recommender skill's plugins reference, and the skill recommends it for codebases that use React, Vue or Angular.